After inheriting a folder of VCL files for her newspaper's Fastly service, a developer finds them inconsistently laid out and doesn't know whether they contain errors. She wants her coding agent to help check and tidy them before she ships a change.

Falco is the tool for that work. It handles VCL linting, testing, simulation and formatting. The Fastly Agent Toolkit, a plugin made by Fastly and listed in the Claude plugin marketplace, includes a skill that covers Falco among its six skills. She installs the `falco` skill, which gives the agent curated reference documentation to consult and activates automatically based on context. She can then use one of the prompts that Fastly's listing suggests: "Lint my VCL files and fix any errors".